Claude Data can read data in Claude Sheets. Anthropic stated this in the Claude changelog entry announcing that Claude Sheets was generally available, with the line "Claude Data can now read data in Claude Sheets." Claude Sheets is the feature that turns a chat request for a tracker, budget or model into a spreadsheet with tabs and formulas, editable by the user, their team and Claude.